A marina manager asked a freelancer for a dockside screen that shows upcoming wind and temperature. The freelancer plans to pull the numbers out of forecast sentences with regular expressions.

The `get_forecast` tool in the Model Context Protocol (MCP) weather tutorial, built with the Ruby MCP SDK, already returns those values as JSON matching its output schema, the declared shape of its result. The top level is an object with three required properties: `latitude` and `longitude`, both numbers, and `periods`, an array of forecast periods ordered soonest first. Each period is an object in which all six properties are required:

```ruby
properties: {
  name: { type: "string" },
  temperature: { type: "integer" },
  temperature_unit: { type: "string" },
  wind_speed: { type: "string" },
  wind_direction: { type: "string" },
  detailed_forecast: { type: "string" }
}
```

`temperature` is an integer with its unit in a separate field, while `wind_speed` is a string. The first entry of `periods` is the nearest one, which suits the top row of the screen.